Shoppers chatting with a bike-shop fitting assistant upload photos of their frames, and a size cap removes the oldest images as the chat grows. The developer cannot remove that cap this month and does not want customers to see failed replies.

Dropping media edits an earlier turn. With preserved thinking on the Claude API, here on Claude Fable 5.1, each `thinking` block is bound to the conversation that came before it, so blocks after the removed photo stop matching. Setting `prefix_mismatch_behavior` to `"drop_block"` lets the harness degrade: the request is still served.

The price is the reasoning after the edit point, which is lost. The value is set explicitly, under the header that enables the field, and is treated as a stopgap. Logging the `input_transformations` entries shows which conversations are paying that price.